An interrupted or failed turn in Claude Managed Agents may never deliver the buffered `agent.message` that would replace a live preview's partial text. Normally the sequence is `session.status_running`, `span.model_request_start`, `event_start`, a run of `event_delta` events of any length, and the buffered message, followed by one closing event. That closing event arrives even when the message does not, which makes it the cue to shut any preview still open. Its type is `span.model_request_end`.